**Meant $500, got $5: a units mistake in spending caps**

A developer who types `"500"` expecting a five-hundred-dollar limit in the Claude Managed Agents beta has set a limit of $5. The value is read as cents, so the dollar figure has to be multiplied by 100: $25.00 becomes `"2500"`. It is also sent as a string holding an integer. The field in question is `amount`, inside the `max_list_cost` object of a `budget`.